**Worst case if we don't update our authorization rules for 0.20.0?**

*Access to our self-hosted Claude Managed Agents deployment is decided by our own authorization service, not the built-in roles. If rules go stale after the upgrade, people just get locked out, right? That we can live with.*

The risk runs the other way as well. Release 0.20.0 renamed some of the actions that your rules allow or deny, and it split others into narrower actions. A rule that denies an old action name doesn't deny the new name, so rules written for the old names can silently grant more access than you intend.

This affects deployments where your own authorization service, also called a policy engine, controls access in place of the built-in roles. Update that service before you upgrade your servers.